**Q: In the Zoom plugin's sample role check, if a role only lists `meeting:read:admin` and I ask about plain `meeting:read`, it should still pass, shouldn't it?**

It should, and it does. The function `roleHasScope(role, requiredScope)` in the Zoom plugin's authorization-patterns reference (anthropics/knowledge-work-plugins repository) accepts either an exact match or an `:admin` scope whose base form, with `:admin` removed, equals the required scope. It looks the role up in `ROLES`, the example object that maps role names to scope lists, and returns false for an unknown role.

```javascript
function roleHasScope(role, requiredScope) {
  const roleConfig = ROLES[role];
  if (!roleConfig) return false;

  return roleConfig.scopes.some(scope => {
    if (scope === requiredScope) return true;
    if (scope.endsWith(':admin')) {
      const baseScope = scope.replace(':admin', '');
      if (baseScope === requiredScope) return true;
    }
    return false;
  });
}
```

This is logic for your own application, not Zoom's internal authorization.